A gym owner is opening a second location and wants to promote it online. He needs paid ads for Meta, a swipeable multi-image post, a banner, and something animated to lay over a short clip of the new space. The Moda plugin in the Claude marketplace lists each of these among the things Claude can create with it. On the still side it makes Meta ads, social posts, carousels, images, and banners. On the moving side it makes animated posts, motion graphics, and video overlays. He connects Moda, adds the gym's brand, and asks Claude for what he needs, starting perhaps with a prompt that Moda's listing suggests: "Make three Meta ad concepts in our brand."